**Why would anyone wrap `worker.run()` in `asyncio.create_task`? For a self-hosted Claude Managed Agents worker in Python, awaiting it directly looks simpler.**

The task gives you something to cancel. When you cancel the task running an `EnvironmentWorker` (the Python SDK's polling worker for this beta feature) rather than killing the process, the worker can stop the work item it has in flight and upload changed memory files before exiting.

The pattern has three parts: create the task, register `task.cancel` for `signal.SIGINT` and `signal.SIGTERM` with `loop.add_signal_handler`, and suppress `asyncio.CancelledError` while you await the task. With `asyncio`, `contextlib`, and `signal` imported, and `worker` already constructed inside your async function:

```python
task = asyncio.create_task(worker.run())
loop = asyncio.get_running_loop()
for signum in (signal.SIGINT, signal.SIGTERM):
    loop.add_signal_handler(signum, task.cancel)
with contextlib.suppress(asyncio.CancelledError):
    await task
```